An executive assistant pastes Zoom details into emails by hand every week and has asked the company's automation developer whether a script could fetch them. Two operations in the Zoom Meetings API apply, both listed under the Invitation & Registration tag in the REST API reference of the partner-built Zoom plugin for Claude (`anthropics/knowledge-work-plugins`).

To read what already exists, the script gets the meeting invitation:

```
GET https://api.zoom.us/v2/meetings/{meetingId}/invitation
```

That operation's ID is `meetingInvitation`. To create the meeting's invite links, it sends a `POST` to a different path, named `meetingInviteLinksCreate`:

```
POST https://api.zoom.us/v2/meetings/{meetingId}/invite_links
```

The paths differ in spelling as well as method: `invitation` for reading and `invite_links`, with an underscore, for creating. The developer should check the Zoom API Hub operation pages for exact scopes before implementing either call.